Even an Anthropic organization that has been deleted can affect your storage test, because its storage destinations may still be counted. When you connect a customer-owned Amazon S3 bucket for Enterprise Frontier Safeguards (in beta), **Test setup** rejects a setup that another Anthropic organization has partly used, and it also rejects a bucket name that is in use in a different AWS account. In the Claude Console, either situation appears as a failed check beginning "Another organization's External Storage".